A Claude Managed Agents session that completed and one that hit an unrecoverable error end up reporting the same status. Both are permanently unusable, with no way back to an active state, and both show `terminated`. Code that treats this value as proof of failure will misreport completed sessions; fetching the session distinguishes completion from an unrecoverable error.